# Briefing: Version Management and Deprecated Calls in Jira Cloud

**Scope.** This briefing covers version handling and two deprecations recorded in the Jira API reference of the jira-api skill in Anthropic's claude-tag-plugins repository.

**Deprecation one: deleting a version.** `DELETE` on `/rest/api/3/version/{id}` is deprecated. The replacement is `POST /rest/api/3/version/{id}/removeAndSwap`. `GET` and `PUT` on `/rest/api/3/version/{id}` remain the way to read or update a single version. To see how many issues refer to a version, `GET /rest/api/3/version/{id}/relatedIssueCounts` returns counts by `fixVersion` and by `affectedVersion`.

**Deprecation two: Agile issue lists.** Jira Cloud's endpoints for boards, sprints and epics live under `/rest/agile/1.0/`. They page with `startAt` and `maxResults` and put results under `.values`, or under `.issues` when the list holds issues. The `GET` calls that list the issues of a board, backlog, sprint or epic are deprecated. Their enhanced equivalents are under `/rest/software/1.0/` and paginate by token.

**Listing versions.** A project offers two paths. `GET /rest/api/3/project/{keyOrId}/versions`, in the plural, returns every version with no paging and is meant for small lists. `GET /rest/api/3/project/{keyOrId}/version`, in the singular, is paged.

**Creating versions and components.** `POST /rest/api/3/version` takes `projectId`, `name`, `description`, `startDate`, `releaseDate`, `released` and `archived`; the documented body shows `"released":false` and `"archived":false`. `POST /rest/api/3/component` takes `project`, `name`, `description`, `leadAccountId` and `assigneeType`. Components still support `GET`, `PUT` and `DELETE` on `/rest/api/3/component/{id}`.